**Onboarding memo: handing coding work to our Claude Opus 5 agent**

Welcome to the team. This memo explains how we assign tasks to the coding agent.

**What to give it.** Claude Opus 5 was built for complex agentic coding and enterprise work, and long-horizon tasks (jobs that run across many steps) are a particular strength. Its gain over Claude Opus 4.8 and other prior models shows most on hard work: features that span multiple files, larger refactors and end-to-end feature builds. A single-turn edit also comes out well, though the gap from older models is narrower there.

**How to write the ticket.** Put the entire specification in the first message, then let the agent run. Claude Opus 5 does its best work that way, and it carries tasks to completion instead of leaving placeholders or stubs.

**What you will see while it works.** Our system prompt limits narration with this text:

```text
Before your first tool call, say in one sentence what you're about to do. While working, give a brief update only when you find something important or change direction. When you finish, lead with the outcome: your first sentence should answer "what happened" or "what did you find," with supporting detail after it for readers who want it.
```

Expect a one-line plan, occasional updates and a final message that opens with the result.

**Subagents.** A subagent is a helper agent to which the main agent delegates part of a job. Claude Opus 5 manages teams of them well. The writer-verifier pattern, in which one agent produces work and another checks it, is effective, and agents rarely overwrite one another. On projects where cost matters, we cap delegation.